A freelance consultant named Kenji has just been given access to a new client's Retool workspace. Before he proposes any changes, he wants a picture of how the place is laid out and how the client's account is set up.

Five tools in the Retool plugin for Claude fit this survey. Folders have a pair, `retool_list_folders` and `retool_get_folder`. Environments have a matching pair, `retool_list_environments` and `retool_get_environment`. The organization has a single tool, `retool_get_organization`.

All five carry "list" or "get" in their names. Going by those names, the list tools cover all folders or all environments, while the get tools fetch one folder, one environment or the organization. According to the plugin's Claude marketplace listing, it connects Claude directly to a Retool workspace, with work done from Claude Chat or Code, so Kenji can use whichever of the two he prefers.